**Untrusted code from several customers, self-hosted Managed Agents. One environment for all of them?**

No. When Claude Managed Agents self-hosted sandboxes run untrusted code, use one workspace plus one environment per trust boundary. If your customers shouldn't trust one another's code, each is its own boundary and gets both a separate workspace and a separate environment, created with `config={"type": "self_hosted"}`.

An environment key (`ANTHROPIC_ENVIRONMENT_KEY`) is scoped to a single environment's work queue, so separate environments also mean separate keys. This separation is yours to set up: tools run on infrastructure you control, and Anthropic cannot sandbox tool execution inside your container.